**Q: Our tool drives `claude -p` with telemetry off and forwards text from another system into the conversation mid-turn. Does Claude treat that text as coming from me?**

From Opus 4.8 on, yes, unless you mark it. Claude Code 2.1.332 (November 25, 2026) changed mid-turn messages, meaning those sent while a turn is in progress, in the SDK and `claude -p` to count as the user's own where feature flags aren't fetched. That is the case on clouds and with telemetry off, so your setup qualifies. Since your forwarded text is relayed and not written by the user, mark it with:

```
isSynthetic: true
```